**Cron job in Python to log the backlog of a self-hosted environment**

*I'd like a tiny scheduled script that prints how much work is queued for our self-hosted Claude Managed Agents workers. I've barely touched the SDK. What does it need?*

It needs a client and the environment's ID, which you pass to the beta `stats` method of the Python SDK:

```python
import os

import anthropic

client = anthropic.Anthropic()

stats = client.beta.environments.work.stats(os.environ["ANTHROPIC_ENVIRONMENT_ID"])
print(f"depth={stats.depth} pending={stats.pending}")
```

Here `stats.depth` is the number of items waiting to be claimed, and `stats.pending` is the number a worker has claimed but not yet acknowledged. Schedule the script outside the worker host and authenticate with your organization API key. Setting `ANTHROPIC_API_KEY` on the worker host would expose that organization-scoped credential to agent tool calls.